A veterinary clinic chain installed its appointment agents long ago and still runs self-hosted Claude Managed Agents 0.16.0. The engineer planning the jump to 0.20.0 sees a group of changes labeled "From 0.18.0" and assumes that it is meant for someone else.

It applies to this deployment too. The upgrade changes are grouped by starting release, and you work from the first group through the one for your own release. The 0.18.0 changes therefore cover 0.18.0 and everything older, and the clinic then continues with the groups for older releases. Only a deployment on 0.18.0 or later may move from the 0.18.0 changes directly to the "Stop running work" stage.

The release number is in the name of the archive that you installed from. Installing the releases in between is unnecessary. Unless an item says otherwise, edit only the new release's files, before the maintenance window.